**When is it worth moving from Claude Opus 5.6 up to Claude Fable 5.2?**

*We picked Opus 5.6 without much thought. How do we know whether we should switch?*

Claude Opus 5.6 is the recommended starting point for most workloads when you are unsure which model to use, so your choice was reasonable. Two situations point toward Claude Fable 5.2. The first is work that involves demanding reasoning or long-horizon agentic tasks. The second is evidence from your evals, the tests you run to score model output: if Claude Opus 5.6 at higher effort still falls short on them, try Claude Fable 5.2. One caveat covers both models. An organization that uses zero data retention should check the data retention requirements before choosing Claude Opus 5.6 or Claude Fable 5.2.